At 9:02, the developer of a language-learning app puts the hourly flashcard-generation job on hold after spotting an odd translation. New cards keep arriving for a few more minutes. Later he wants one trial batch without switching the hourly rhythm back on.

Both points follow from how pausing works for a scheduled deployment in Claude Managed Agents, the beta feature (header `managed-agents-2026-04-01`) that starts an agent session at each cron firing. A pause suppresses scheduled triggers from then on and nothing else. The 9:00 session was already running, so it continued. Manual runs also remain permitted on a paused deployment, which gives him the trial batch. In the Python SDK:

```python
client.beta.deployments.pause(deployment.id)  # no more scheduled triggers
client.beta.deployments.run(deployment.id)    # still starts a session now
```

The schedule stays suppressed until `client.beta.deployments.unpause(id)` is called.